Reviewing a contractor's pull request, an engineering lead suspects that some calls into Zoom's device-testing library were typed from memory and may not exist. He wants a list to check them against.

The Probe SDK Reference Map in the `probe-sdk` skill of the partner-built Zoom plugin for Claude (repository anthropics/knowledge-work-plugins) gives eleven core Zoom Probe SDK methods, drawn from the global and class reference surfaces:

```
requestMediaDevicePermission
requestMediaDevices
diagnoseAudio
diagnoseVideo
startToDiagnose
stopToDiagnose
stopToDiagnoseVideo
releaseMediaStream
reportBasicInfo
reportFeatures
cleanup
```

He compares spellings letter by letter, noting that `stopToDiagnose` and `stopToDiagnoseVideo` are separate entries. The map calls these the core methods, so a name missing from the list should be confirmed in the API reference at https://marketplacefront.zoom.us/sdk/probe/index.html.